A brief spike that costs one minute and needs no decision from the business owner is not announced to him. That is the reasoning when Canva returns a rate-limit error for the first time in a session: Claude pauses for 60 seconds, then retries that single candidate design and nothing else. The quiet retry applies to the first hit only. It appears in `okonkwo-campaign.md`, the worked example that Anthropic's small-business plugin provides for its social-content-engine skill.